**Q: As I understand it, a profile I choose on purpose in `ant` always beats a leftover `ANTHROPIC_AUTH_TOKEN` from an earlier admin session. True?**

A: Not for two of the ways to choose one. When `ANTHROPIC_API_KEY` or `ANTHROPIC_AUTH_TOKEN` is in your environment, it takes precedence over the active profile (the one set with `ant profile activate`) and over a profile named by `ANTHROPIC_PROFILE`. Your Claude API requests then go out with the environment credential, which here is the leftover token, and `ant` prints a note on stderr saying so.

You can unset the variable in that shell. Alternatively, with the latest version of `ant`, pass `--profile`, which makes requests ignore both variables unless you pipe a key or token to the command. `ant auth status` shows which credential won.